Staging and production live in separate Claude workspaces at an online-course company, and an internal page shows where each API key belongs. With Claude API version `2026-10-21`, that column has nothing to display.

The Admin API's key responses (list, retrieve, and update) no longer contain `workspace_id` in this version. A `scope` field describes the key's reach instead, and its values differ from the old ones. A key scoped to a workspace has that workspace's real ID in `scope.workspace_id`, and the default workspace is included. A key scoped to the whole organization has no `workspace_id` and looks like this:

```json
"scope": {"type": "organization"}
```

The page should handle both shapes. Its "show one workspace" dropdown can stay as it is, since the `workspace_id` filter on the API key list endpoint is unchanged.